**Does Cyera Agent Guardian only protect stored data? I assumed it left data alone once it starts moving.**

No, the stated scope is wider than storage. According to Cyera's Claude Marketplace listing, Agent Guardian secures data in three states: at rest, in motion and in use. The listing describes the product as establishing an active control layer across Claude environments, and says it provides continuous visibility, governance and control at every interaction point. Stored data is the first of the three states, so by Cyera's account data that is being moved or being worked with falls under the same layer.